# The Explanatory Output Style Plugin: An Overview

Claude Code's Explanatory output style has been deprecated. The Explanatory Output Style plugin recreates it in a different form. The plugin lives in `plugins/explanatory-output-style` of Anthropic's GitHub repository `anthropics/claude-plugins-official`, and it is built as a SessionStart hook, which the plugin uses to inject additional context into every session.

## Aims

While the plugin is enabled, instructions are added automatically as each session begins. They encourage Claude to do three things:

1. Provide educational insights about implementation choices.
2. Explain codebase patterns and decisions.
3. Balance task completion with learning opportunities.

## The insight block

The injected context instructs Claude to give brief educational explanations at two points: before it writes code and after it writes code. Each explanation takes the form of a block headed `★ Insight`, set between horizontal lines and holding 2-3 key educational points:

```
`★ Insight ─────────────────────────────────────`
[2-3 key educational points]
`─────────────────────────────────────────────────`
```

## Subject matter

The insights are meant to be about the user's own project. According to the plugin's README, they focus on the specific implementation choices made for the codebase, the patterns and conventions found in the code, and trade-offs and design decisions. Codebase-specific details take priority over general programming concepts.